# Claude plugins: questions and answers

**I added a plugin in claude.ai. Why hasn't Claude Code loaded it?**
Claude Code downloads the plugin as a synced plugin the next time you begin a session signed in to the same account. Loading it takes one more step: run `/reload-plugins` in that session, or start Claude Code again.

**I installed a plugin from the Claude Code command line. Will it be on my claude.ai account?**
No. Plugins installed from the command line aren't added to your claude.ai account.

**Why can't I turn off or remove one of my plugins?**
On Team and Enterprise plans, one reason is that your organization installed it as **Required**. A required plugin stays installed and on, and members can't turn it off or remove it. An organization can also mark a plugin **Installed by default**. That kind arrives in your plugins list without you adding it, and you're allowed to turn it off.

**How do I run a plugin's command?**
A command is a named action. Type `/plugin-name:command` in Cowork or Claude Code. In chat, a command loads as a skill (instructions that Claude follows for a task), so type `/` in the message box and look for it in the same menu that lists skills.

**Does adding a plugin give me access to the service that its connector reaches?**
Not necessarily. A connector gives Claude access to an external tool or data source, and the provider runs that service. The provider may ask for its own account or for a paid plan.